**Q: Need the command for putting my product in an avatar's hands with QuickDesign. One avatar photo, two product shots.**

The QuickDesign skill's multi-reference image edit uses nano-banana-2 with one `--reference-image` flag per photo:

```bash
quickdesign image generate \
  --model nano-banana-2 \
  --reference-image /path/to/avatar.jpg \
  --reference-image /path/to/product-side.jpg \
  --reference-image /path/to/product-top.jpg \
  --aspect-ratio 9:16 \
  --resolution 2K \
  --prompt "@Image1 holds a sneaker matching @Image2 exactly (replicate the stitching pattern visible in @Image3)..." \
  -o ./edit.png --wait
```

References are labeled in the order they are submitted. The avatar comes first as `@Image1` and supplies identity. The side photo is `@Image2`, the product hero, and the top photo is `@Image3`, the product detail. This example sets `--aspect-ratio 9:16` and `--resolution 2K`, names `./edit.png` as the output with `-o`, and includes `--wait`.